Capacity planning for accelerated Claude traffic starts with knowing which allowance each request consumes. Requests at fast speed count against a dedicated fast mode rate limit, distinct from the standard rate limits. If a service sends such requests to both Claude Opus 5.6 and Claude Opus 5.5 on a platform where each has fast mode, the two streams draw on one shared limit. The platform matters as well: quotas and rate limits on Claude Models on Google Cloud (Google managed) are handled by Google Cloud.